Sam, the only technician at a small architecture office, needs Claude's shell commands to reach one more host and would prefer not to edit a file by hand.

Claude Desktop on third-party (3P) exposes the egress allowlist, `allowedEgressHosts`, in its in-app configuration window. Sam follows four steps:

1. Go to **Capabilities**.
2. Edit **Allowed egress hosts**.
3. Click **Apply Changes**.
4. Click **Save & Restart**.

Later Sam wants to return the setting to its unconfigured state. Deleting every host isn't enough, because removing the last one leaves an empty list. To unset the key, Sam selects **Not set** once the list is empty. The choice has consequences in Code sessions: on a device whose only configuration is the local configuration file, an empty list turns on Claude Code's sandbox with no host allowed, while an unset key doesn't turn it on by itself.